**GoMarble: a paid media agent inside Claude**

GoMarble is a plugin listed in the Claude marketplace. Its listing describes it as "GoMarble's paid media agent inside Claude." Paid media means advertising that a business pays to place, and the plugin's work centers on the accounts where that advertising runs.

**What it connects**

The plugin joins two groups of services. Five ad platforms make up the first group: Meta, Google, TikTok, LinkedIn and Microsoft Ads. The second group has four services: GA4, Shopify, Klaviyo and Search Console. Once these are connected, the listing says, a user can "ask what changed and why."

**What it analyzes and writes**

According to the listing, the GoMarble plugin can carry out several kinds of analysis and writing:

- It diagnoses performance.
- It analyzes winning creative, where "creative" is the advertising term for the content of an ad.
- It researches competitor ads.
- It writes creative briefs, the documents that describe what new ad content should be.
- It builds reports.

Three of these tasks concern ad content: the analysis of winning creative, the research into competitors' ads, and the writing of briefs. The remaining two, diagnosis and reporting, concern how the advertising is performing. All five are capabilities that the GoMarble listing claims for the plugin.